**Why doesn't `--help` show the MCP Inspector's CLI options?**

*I ran `mcp-inspector --help` looking for the CLI's flags, such as `--method`, and got the launcher's help. Then I put `--help` after my server command and got the same text.*

Both results are expected, because neither command had a mode flag. When none of `--web`, `--cli` or `--tui` is given, `-h` or `--help` at any position, including after a server command, makes the `mcp-inspector` launcher print its own help and exit. Add a mode flag and the help request is passed on to that client. For the full flag reference of the MCP Inspector's CLI client, run:

```bash
mcp-inspector --cli --help
```